**Q: Don't I have to install Git for Windows before I can start a Code session in Claude Desktop?**

That requirement was dropped for local sessions that don't use a worktree. Claude Desktop v1.49585.0 (2026-09-08) removed the Git requirement for those sessions, so on Windows, Git for Windows (Git Bash) was no longer needed to start one. The removal did not cover sessions that use a Git worktree. Git Bash can also matter for hooks: v20.24353.0 (2027-01-05) changed hooks on Windows so that a hook that is a `.sh` file needs Git Bash. Without it, that hook doesn't run, and a `PreToolUse` hook blocks its tool call.